Given a `mem_...` ID and the store it belongs to, host-side code can read exactly what that file says. This is useful for checking a note before correcting it in a Claude Managed Agents memory store (public beta). One Python SDK request fetches the memory, content is included by default, and the text sits on the `content` attribute of the result. The method is `memories.retrieve`:

```python
mem = client.beta.memory_stores.memories.retrieve(memory_id, memory_store_id=store.id)
text = mem.content
```